The Admin API for project tags, in beta for eligible Claude Enterprise organizations as of Dec 10, 2026, lets an organization set tags on its claude.ai projects from its own systems. A tag attaches a code, such as a cost code, to a project. Once projects carry those tags, the organization's usage and cost reports group by the codes it already tracks.